**Can I just delete `RUN test -r /etc/terminfo/d/dumb`? It looks like it does nothing except break my build.**

Keep it and fix the path. In a sandbox image for self-hosted Claude Managed Agents, `d/dumb` is the terminal description that the worker's `bash` reads, and this line stops the build when the file is missing. `/etc/terminfo` is the right directory on Alpine with `bash` installed. On another base, such as Debian or Ubuntu, it's `/lib/terminfo` or `/usr/share/terminfo`, whichever holds `d/dumb`. Write that directory in both the setting and the check. If the file turns out to be under `/lib/terminfo`:

```dockerfile
ENV INPUTRC=/etc/inputrc TERMINFO=/lib/terminfo HISTFILE=/dev/null
RUN test -r /lib/terminfo/d/dumb
```

Both lines belong before any `USER` line.